**How to change, switch off, delete or add a hookify rule**

Hookify, a plugin published in Anthropic's claude-plugins-official GitHub repository, stores each rule as a markdown file. The files live in the project's `.claude` directory and are named according to the pattern `.claude/hookify.*.local.md`, for example `.claude/hookify.dangerous-rm.local.md`. Most rule management is therefore ordinary file editing.

**1. See what exists.** Run the command that shows all rules configured in the project:

```
/hookify:list
```

Its definition is in `plugins/hookify/commands/list.md`. It locates rule files by running the Glob tool with the naming pattern above, so a rule file should follow that pattern to be found.

**2. Modify a rule.** Open its `.local.md` file and edit it directly.

**3. Disable a rule without removing it.** In the frontmatter, the settings block at the top of the file, set:

```
enabled: false
```

**4. Turn a rule back on.** Change the same line to:

```
enabled: true
```

**5. Delete a rule.** Remove its `.local.md` file.

**6. Create a rule.** Use the `/hookify` command, for instance:

```
/hookify Warn me when I use console.log
```

None of these steps calls for a restart. The footer that `/hookify:list` prints under its report lists the five management actions and reminds users that changes to rule files take effect immediately.